**Decision guide: acting on `stop_reason` after an on-demand compaction call**

An HTTP 200 does not show whether on-demand compaction (Claude API, beta `compact-2026-09-04`) produced a summary. The API returns 200 in both outcomes, so the application branches on `stop_reason` and `content`.

| `stop_reason` | `content` | Meaning |
|---|---|---|
| `compaction` | exactly one signed `compaction` block | The summary was written |
| `max_tokens` | empty | The summary was cut off |
| `model_context_window_exceeded` | empty | The summarization prompt had no room |
| `refusal` | empty | The summarization call ended in a refusal |
| `tool_use` | empty | The summarization call ended in a tool call |
| `end_turn` | empty | The summarization call produced no text |

In the five empty cases no block exists, and the stop reason is the one that the summarization call itself ended with.

**Resend with more room** when the reason points at output space, as `max_tokens` does.

**Resend with fewer messages** when the reason points at input size, as `model_context_window_exceeded` does. A compaction request still has to carry exactly the `messages` of a request that was already sent, so pick an earlier, shorter request.

**Continue without a summary** when a retry is not wanted. The conversation can go on with no block.

Size `max_tokens` before the first attempt so that the summary has space:

- 16,000 is the minimum to use.
- A streamed request at `xhigh` effort should set 64,000.
- A streamed request at `max` effort should set the model's output limit.

A parser should not look for ordinary assistant text next to the block, because a successful compaction response contains the block alone.